**Q: New to all this, sorry! I ran `mcpdo connect` with the MCP Inspector and the background thing apparently won't come up. Where do I look for the reason?**

Open `mcpdod.log`. The background process is `mcpdod`, the daemon that mcpdo starts automatically in Inspector v2, and its startup failures are written to that file along with its secret-store warning. The log captures the daemon's stderr.

You will find it in the daemon directory, which is `MCP_INSPECTOR_DAEMON_DIR` if set, then `MCP_STORAGE_DIR`, then `~/.mcp-inspector`. With the default location on macOS or Linux:

```
cat ~/.mcp-inspector/mcpdod.log
```

Read it right after the failure, because the log is recreated on each daemon start. A shell in private mode, set up with `eval "$(mcpdo private)"`, has its own daemon directory, exported as `MCP_INSPECTOR_DAEMON_DIR`, so check there instead.